**The `schema_enforcement_failed` stop reason**

`schema_enforcement_failed` is a stop reason that a Claude Opus 5.6 response can carry when it doesn't match the schema you supplied. Such mismatches are rare. It applies to both structured outputs and strict tool use, and Claude Opus 5.5 doesn't return it. Amazon Bedrock returns an error instead of this stop reason. Check the stop reason and handle failures before you parse JSON or run a strict tool call.

```text
stop_reason: "schema_enforcement_failed"
```